**Q: I came across something called Era Context while browsing Claude plugins. What is it for?**

Era Context is a plugin for personal finance, listed in the Claude marketplace at claude.com/marketplace/plugins/era-context. Its tagline on the listing is "Manage your personal finances using Claude," and the page offers an "Add to Claude" link. The listing also names the tools that the plugin provides. Those names point to everyday money tasks: `accounts__check_account_balance` for account balances, `transactions__list_transactions` for transactions, and `insights__analyze_spending` for spending analysis are three of them.